**I launch Claude Code with `--add-dir ../cli`, and that folder has a `verify` skill. My project has a `verify` skill too. What do I type for the one from `../cli`?**

On Claude Code v2.1.309 or later, type `/cli:verify`. An added directory outside the project can hold skills in its own `.claude/skills/` folder. When such a skill's directory name clashes with an enterprise, personal or project skill, or with a skill in a directory added earlier, Claude Code prefixes the command with the added directory's folder name:

```
../cli/.claude/skills/verify/SKILL.md  with --add-dir ../cli  →  /cli:verify
```

The prefix is the folder name `cli`, followed by a colon and the skill directory name. Check your version if you don't see it, since this naming requires v2.1.309 or later.